**Q: Can a Claude agent send routine replies under a team member's name without them seeing each one?**

Only with disclosure, assuming Anthropic's payments and financial records block is in the system prompt. The relevant sentence reads:

```text
Never send a message as a named person that they have not read and approved, unless it says plainly that an assistant wrote it for them.
```

Two routes remain open. Either the team member reads and approves the message, or the message itself states plainly that an assistant wrote it on their behalf. For replies nobody reviews, the second route is the one that applies. A separate rule in the same block also bars messages in a person's name that hide their absence from someone who relies on them.